**What can the EFS policy for new workspaces enforce?**

*Short version, please: which settings can I require for new Claude Platform workspaces under Enterprise Frontier Safeguards?*

The organization-wide policy for new workspaces in Enterprise Frontier Safeguards (EFS, in beta) gives you these choices in the Claude Console:

- **Review:** require that Anthropic Human Review is on, or require that it is off. This choice sits under **Who reviews flagged cases?**
- **Storage:** require customer-owned storage, meaning your own Amazon S3 or Google Cloud Storage bucket.
- **Encryption:** require a customer-managed key, which you create in your own key management service and register with Anthropic.
- **Specific resources:** name a particular bucket or a particular key.

So you can either demand a kind of resource in general or point new workspaces to an exact one.